The cold-call-prep skill of the Law Student plugin (anthropics/claude-for-legal, published by Anthropic) follows a fixed workflow. First it identifies the reading. Next it predicts 6-10 likely questions, weighted to the professor's known tendencies. It then drills them in a Socratic pattern: ask, wait, push back, and narrow the question when the student is stuck, without giving answers. The session closes with a post-drill summary that sorts questions into strong, shaky and missed and lists what to re-check before class.